Setting a workspace's overrides for one rate-limit group in the Claude API starts with looking up that group's entry. Call the beta endpoint `GET /v1/organizations/rate_limits`, find the entry whose group you want to override, and copy the entry's `id`. Because this identifier differs between organizations, it has to come from your own organization's listing. The copied `id` is then passed as `rate_limit_id` when the workspace overrides are set.